**Q: Which supporting docs come with the inventory-planner skill?**

The inventory-planner skill in Anthropic's small-business plugin (GitHub repository anthropics/knowledge-work-plugins) lists five reference files:

- `reference/data_sources.md` covers Shopify, Square, NetSuite and the CSV path, with the required fields.
- `reference/velocity_and_reorder.md` explains the 7/28-day math, distortion handling and reorder sizing.
- `reference/seasonality.md` says when to adjust, when to ask the owner, and how to say which was done.
- `reference/po_drafting.md` describes purchase order structure and vendor email drafting.
- `reference/gotchas.md` collects the mistakes that stock out a bestseller or bury cash in a pallet.